# The MCP Roadmap and Its Release Calendar

The Model Context Protocol (MCP) publishes a roadmap in which its Core Maintainers describe where they want the protocol to go over the coming six to twelve months. The edition last updated on 2026-11-16 names priority areas and the deliverables expected from Working Groups and Interest Groups. It records current thinking and makes no firm commitments. Priorities can shift, an item can arrive in a different form or be deferred, and work that the roadmap never lists can still end up in a release.

## The next release

As of that edition, the target for the next specification release is March 30, 2027. An earlier target of December 2026 was replaced by this date. The March release is the first one on MCP's six-month release cycle, and it draws on planning that was completed in August 2026.

Changes to the specification are proposed as Specification Enhancement Proposals (SEPs), which the Core Maintainers review. For the March 2027 release, their review window closes at the soft freeze date, which falls 2.5 months before the release. The same date matters for SEPs that were already accepted: they stay accepted, but they must be Final and merged by the soft freeze to be included.

## Dates in order

| When | What happens |
|---|---|
| August 2026 | Planning used by the March 2027 release was completed |
| 2.5 months before the release | Soft freeze; Core Maintainer review window closes |
| Late January 2027 | Planning begins for the September 2027 release |
| March 30, 2027 | Target for the next specification release |
| Late July 2027 | Planning begins for the March 2028 release |

Exact milestone dates and the targeted SEPs appear on the 2027-03-30 release page at `voting.modelcontextprotocol.io/p/releases/2027-03-30`.